**Q: I assumed the LinkSquares plugin for Claude only searches and reads documents and has nothing for uploading files. True?**

That assumption misses two tools. The LinkSquares plugin's tool list on the Claude marketplace includes `list_uploaded_files` and `render_file_upload_widget`, both named for file uploads. Search and document text have their own three tools: `search_documents_public`, `search_results_public` and `get_full_document_text`. Searching your contract repository is one of the activities that the listing describes. These five tools are part of a set of 14, and the remaining nine are named for agreements, contract templates, form fields and legal requests.